Public DNS resolution is a requirement for any endpoint that receives OpenTelemetry spans from the Claude API: the hostname has to exist and resolve to a public IP address. A misspelled, nonexistent host or one without a public address is the likely reason for the delivery error "Invalid address". A lookup that fails partway, say because the DNS server for that hostname answered with an error, is the likely reason for a different message, "Temporary DNS failure".